A custom artifact is an interactive page that Claude builds from scratch in response to what a person asks for. Trackers, quizzes, planners and intake forms are typical examples. The person describes the page their work needs, and Claude produces a working first version that opens beside the conversation. Every artifact also gets its own link, which lets the person share it with their team so that everyone can work in it together.